The manager of a dental supply shop can't remember whether his account with the automation service was ever linked to Claude. Anthropic's build-connector skill (small-business plugin) has Claude check before doing anything else, by calling `ToolSearch` for `discover_zapier_actions`. If that doesn't resolve and only an `authenticate` / `complete_authentication` pair of tools shows up, Zapier isn't connected yet.

In that case Claude calls the platform's Zapier authentication tool, which returns an authorization URL. Claude shares the URL, and the manager completes it in his browser. Once he finishes, the rest of the Zapier tool set becomes available automatically.

This links only the Zapier platform. His QuickBooks account, or any other specific app, is not yet connected; the skill handles that in a separate step, once per app.